PDF Token Saver, a plugin in the Claude marketplace on claude.com, includes two components. The first is Pagespool for MarkItDown, which connects to api.pagespool.com. The second is named pdf-token-saver, the plugin's own name written in lowercase with hyphens, and its description covers tasks such as summarizing a PDF link or answering a question about a PDF.